**Cyber status is "active" but all tiers are inactive. Is that a bug?**

*I've been treating `programs.cyber.status` on a Claude API user profile as proof that a tier applies.*

It's a valid state, and the Create User Profile example response shows it:

```json
"programs": {
  "cyber": {
    "requirements": null,
    "status": "active",
    "tiers": {
      "a": {"status": "inactive"},
      "b": {"status": "inactive"},
      "c": {"status": "inactive"}
    }
  },
  "efs": null
}
```

`cyber` is the profile's standing in the Cyber Verification Program. Its status reads `active` when at least one tier is active, or when the profile has only the program's access to earlier models, which is not a tier. `requirements` is `null` when no tier is active. Read the tier you need: `a` (Specialized Access), `b` (Red Team Access) or `c` (Defense Access). No tier implies another, and only retrieving the profile gives the full answer.